**Design note: an organization dashboard on the Admin API and the Compliance API**

The dashboard shows an organization's setup from the Admin API next to recent activity from the Compliance API Activity Feed.

**Admin calls use the non-beta namespace.** As of September 30, 2026, the Admin API methods for organization info, members, invites, workspaces, API keys, rate limits, service accounts, workload identity federation, customer-managed encryption keys, and compliance settings are out of beta. SDK code calls them under `client.organization`, and shell scripts use `ant organization`. The change arrived in these releases:

| Client | Version |
|---|---|
| Python SDK | 1.10.0 |
| TypeScript SDK | 0.130.0 |
| C# SDK | 12.52.0 |
| Go SDK | 1.77.0 |
| Java SDK | 2.67.0 |
| PHP SDK | 0.53.0 |
| Ruby SDK | 1.75.0 |
| `ant` CLI | 1.37.0 |

Those releases retain `client.beta.organization` and `ant beta:organization`, so upgrading to them and renaming calls can be separate steps.

**Names come from a second lookup.** Since September 24, 2026, the feed leaves `filename` and `title` empty or omits them on file, project document, and artifact activities, including older ones. The dashboard stores the ID from the activity and resolves the name using a Compliance Access Key with the `read:compliance_user_data` scope.

**The actor column handles two shapes.** Memory activities from Anthropic's bulk migration off the legacy memory experience carry a `system_actor` with `service` set to `memory-migration` from September 28, 2026. Those recorded before the change were left as they were, with a `user_actor` for the memory's owner. The dashboard does not assume that every memory activity names a user.